Changing a Claude Code setting from your phone, in a session connected over Remote Control, takes an argument in the form `key=value` after `/config`. To find out which keys are available, send the bare command from the mobile app and it lists them. A browser handles things another way: there, entering `/config` takes you to **Settings > Code**.